**Three callable tools for clinical trial work in Claude**

Three tool identifiers appear together in one Claude marketplace listing for clinical trial software and site ranking tools: `search_support_documentation`, `get_ranked_sites` and `get_supported_disease_areas`. They belong to Medidata's MCP Connector for Claude, the connector that lets Medidata users query platform documentation and lets Intelligent Trials customers rank trial sites during protocol planning.